**On a Max plan, I don't have to switch anything on to get skills from MCP servers, right?**

Right. Skills over MCP, the beta feature through which an MCP server delivers its own skills in Claude and Claude Code, is on by default on Pro, Max, and Ultra plans. The default is different for organizations. For Team and Enterprise members who sign in with /login, Skills over MCP is off until an admin, specifically an Owner, turns it on. Anthropic announced these defaults on November 24, 2026.